Zyte Web Data for Claude Code builds typed extraction schemas, which define the fields to extract, through an interactive approval loop. The plugin's marketplace listing adds that it generates page objects, which it describes as maintainable, together with navigation spiders. Everything is then validated with automated test crawls. Schema building is thus the interactive part of this sequence, while the test crawls are automated.